**The Financial Ratio Calculator example skill**

The Financial Ratio Calculator is an example custom skill from the Claude Cookbook tutorial on building custom Skills for Claude (October 15, 2025). Custom skills are expertise packages that you write yourself, unlike Anthropic's pre-built Excel, PowerPoint and PDF skills. Its job is to analyze a company's financial health. It computes key ratios, among them ROE, P/E and Current Ratio, explains what those ratios mean in the context of the industry, and produces formatted reports. Input data can arrive as CSV, JSON or text.